Ravi, a graduate student writing a data portal for his ecology lab, has just installed a security scanning add-on for Claude Code. He isn't sure whether installation was the last step or whether he still has to configure it and sign in.

The add-on is the Semgrep plugin for Claude Code, and one step remains. After installing it, the user runs this command:

```
/semgrep-plugin:setup_semgrep_plugin
```

The command does two jobs: it configures Semgrep, and it authenticates the user's account. The order is install first, then setup. The plugin's automatic behavior is described as starting once it is set up, so Ravi runs the command before going back to his portal. After that, security scans run in the background on every code change, and Claude receives secure coding guidance with each prompt.